**A self-hosted Claude Code runner is missing from its environment**

You started a runner, but it never shows up in your Claude Code self-hosted environment (public beta for Team and Enterprise plans). Begin with the network and verify that HTTPS connections from the host to `api.anthropic.com` succeed. Next, make sure the runner is using a current environment secret. If authentication is what failed, the runner states why it was rejected in a log line tagged `[runner:fatal]`.